Skills synced from claude.ai into Claude Code cloud sessions were renamed in version 2.1.269 so that their names line up with Claude Desktop. Referring to such a skill by its bare name keeps working as long as nothing else uses the same name. The full form these synced skills now carry is `anthropic-skills:<name>`.